**Q: I'm new to the Python SDK. In a session update, how does an MCP toolset know which server it belongs to?**

By name: the toolset's `mcp_server_name` matches the `name` of an entry in `mcp_servers`. In this Claude Managed Agents (beta) call, both are `"linear"`, and `session` is an existing session:

```python
client.beta.sessions.update(
    session.id,
    agent={
        "tools": [
            {"type": "agent_toolset_20260401"},
            {"type": "mcp_toolset", "mcp_server_name": "linear"},
        ],
        "mcp_servers": [
            {"type": "url", "name": "linear", "url": "https://mcp.linear.app/sse"}
        ],
    },
)
```

Both arrays replace what the session had, so list every tool and server that should remain. The session must be `idle`, and an open workflow run causes a 400 error. The change applies to this session and not to the underlying agent.